Sizing a backyard irrigation system builds up over a long chat about slopes, water pressure and plant zones. A garden-design app does that work on Claude Fable 5.1, then saves money by sending short questions to an older Claude model that cannot read Fable 5.1's `thinking` blocks. The developer asks how to rewrite the history so that the reasoning carries over.

No rewrite does that. The Claude API's model check drops blocks that the current model cannot read and reports `model_binding_mismatch`, so this is a routing decision with two options:

- If those turns need the reasoning, keep the conversation on the model that produced it and change models only at conversation boundaries.
- If those turns need the older model, use it and accept that they run without the newer reasoning.

Under either option, the history stays unedited, thinking blocks included.